Sofia manages developer tooling at an insurance software firm and likes small changes. With eight policies in her gateway file, she planned to move them to the newer key one per week. The first deploy, with one policy renamed and seven untouched, failed at startup.

The Claude apps gateway does not allow a gradual migration of this kind. A managed policy's Claude Code settings go under `code` (recommended) or `cli` (legacy), and a `gateway.yaml` that contains both keys stops the gateway at boot. The same holds when `code` appears alongside `settings`, the earlier spelling of `cli`.

Sofia searches the file for every `cli` and `settings` block and renames all of them to `code` in a single edit. Before that edit she confirms that every gateway replica runs Claude Code v2.1.296 or later, which `code` requires, and in the same edit she deletes any `serve_to_desktop` line.